A bundle in Claude Tag can hold GitHub repositories, and the places where the bundle applies decide which channels can use them. A place is all of Slack, one workspace, or one channel. Bundles are managed in **Organization settings > Claude Tag** (claude.ai/admin-settings/claude-tag): under **Claude's access**, select the **Bundles** tab, then open an existing bundle or click **Add** to create one. Granting repositories this way requires the **Owner** role or the **Claude Tag Admin** permission in the Claude organization.